The tokenizer in Claude Haiku 5.5 is a newer one, and it counts the same text as about 30% more tokens. A tokenizer converts text into the tokens in which context windows, output limits and prices are measured. Token counts recorded for Claude Haiku 4.5 will therefore understate what Claude Haiku 5.5 counts for identical content. The 30% figure is approximate.